Deploy to Vercel is a skill that Vercel shipped for Claude Code and Claude Desktop, making Vercel one of the first companies to build a skill for Claude's directory. Andrew Qu, Vercel's Chief of Software, gave two reasons for moving early. The company had always wanted to shorten the time from idea to production, and people were already doing most of their creative process in Claude, so it made sense to meet them there.